**Glossary of exchange failure reasons for Idira Secure Workload Access**

Secure Workload Access (SWA), the SPIFFE implementation from Idira, issues each workload a JWT-SVID: a short-lived JSON Web Token that carries the workload's SPIFFE ID. Workload Identity Federation exchanges that token for an Anthropic access token to the Claude API. A rejected exchange produces a `401` `authentication_error`, and the reason appears in the Claude Console.

**Authentication events tab.** This Console tab lists the workload's token exchanges and names the reason for a failed one. After a test call, it also shows the token's claims.

**`jwt_issuer_mismatch`.** The token's `iss` claim should equal the issuer URL you registered. If `iss` is your SWA trust domain's issuer URL, set the federation issuer's `issuer_url` to that exact string. A trailing slash counts as part of the value.

**`jwt_kid_not_in_jwks`.** Check which issuer URL the rule's issuer holds. It must be the SWA issuer URL, not the one belonging to your Kubernetes cluster. With a correct URL, move on to key rotation and caching.

**`match_subject_prefix`.** Look at the `sub` claim before you edit anything. Change the rule's `subject_prefix` to match `sub` if the value is the SPIFFE ID of your workload, or of spiffe-helper, the tool that keeps a current JWT-SVID in a file for it.

**`jwt_lifetime_too_long`.** Lifetime is `exp` minus `iat`, and the expected value is `3600` seconds or less unless the issuer's maximum was raised. Either side can resolve it: lower `jwt.token_ttl` on the SWA trust domain, or raise the federation issuer's maximum lifetime in the Claude Console.